Noor, who maintains dashboards for a game studio, switched off `endUserAttribution` in Claude Desktop on 3P (the key, since version 1.25927.0, that sends the signed-in user's identity to the OpenTelemetry collector as `enduser.id`). Yet her collector still shows an `enduser.id` and everyone's computer login names.

Two separate rules cause this. A static `enduser.id` set in `otlpResourceAttributes` is sent even when `endUserAttribution` is off, and when the key is on, the static value takes priority over the sign-in identity in telemetry. The login names arrive through a different attribute, `process.owner`, which holds the OS login name and is always sent. Turning attribution off does not remove it. To change what appears there, Noor sets a static `process.owner` in `otlpResourceAttributes`, and that value replaces the login name.